# Unit tests for the first step of Sign in with Claude (Python)

Tests can pin down the redirect that starts Sign in with Claude, a Beta Service whose parameters can change during the beta. The function under test builds the authorization URL:

```python
import secrets
from urllib.parse import parse_qs, urlencode, urlparse

from authlib.oauth2.rfc7636 import create_s256_code_challenge

AUTH = "https://auth.claude.com"
CLIENT_ID = "clid_01ABcDeFgHiJkLmNoPqRsTuV"
REDIRECT_URI = "https://app.example.com/claude/callback"


def authorization_request() -> dict:
    state = secrets.token_urlsafe(32)
    nonce = secrets.token_urlsafe(32)
    code_verifier = secrets.token_urlsafe(64)
    query = urlencode(
        {
            "response_type": "code",
            "client_id": CLIENT_ID,
            "redirect_uri": REDIRECT_URI,
            "scope": "openid email",
            "state": state,
            "nonce": nonce,
            "code_challenge": create_s256_code_challenge(code_verifier),
            "code_challenge_method": "S256",
        }
    )
    return {
        "state": state,
        "nonce": nonce,
        "code_verifier": code_verifier,
        "authorize_url": f"{AUTH}/oauth/authorize?{query}",
    }


def test_query_string():
    request = authorization_request()
    params = parse_qs(urlparse(request["authorize_url"]).query)
    assert len(params) == 8
    assert params["response_type"] == ["code"]
    assert params["code_challenge_method"] == ["S256"]
    assert params["scope"] == ["openid email"]
    assert request["code_verifier"] not in request["authorize_url"]


def test_values_are_new_each_time():
    first, second = authorization_request(), authorization_request()
    for key in ("state", "nonce", "code_verifier"):
        assert first[key] != second[key]
```

The first test counts eight parameters. Two never vary (`response_type`, `code_challenge_method`), three describe the app (`client_id`, `redirect_uri`, `scope`), and three belong to one sign-in (`state`, `nonce`, `code_challenge`). The client ID shown is a sample; yours comes from platform.claude.com once you have set up the sign-in app by registering the OAuth app.

Its last assertion guards Proof Key for Code Exchange (PKCE), which is mandatory with `S256`. The URL may carry the code challenge, which is the `S256` hash of the random code verifier, but never the verifier.

The scope assertion expects `openid email`, a space-separated request for identity and email address. An app that also wants the user's name adds `profile` and updates the test.

The second test reflects the rule that each click gets new random values. The click handler stores them with the user's browser session and answers with a 302 to `request["authorize_url"]`.